**Q: I assumed browser settings in the Claude Messages API were one global block that applies to every action. Is that so?**

No. The API defines config override objects for individual members of the browser toolset, each named after its action. Three examples:

- `BrowserTripleClickConfig` holds the overrides for `triple_click`.
- `BrowserTypeConfig` holds the overrides for `type`.
- `BrowserWaitConfig` holds the overrides for `wait`.

These differ from the input objects with similar names. `BrowserWaitInput` carries the arguments of one call, such as `duration`, while `BrowserWaitConfig` is the `wait` action's config overrides. For `browser_toolset_20260801`, configuration is organized per member in `BrowserToolsetConfigs`, which has one optional field for each member tool, and a member whose key is absent keeps its defaults.